**Organization-wide installs: who is offered sign-up, and when**

First connection is the moment a Team member is offered sign-up through Claude after your connector has been added for the entire Team organization. The person doing that organization-wide add gets no such offer. There's also no offer in cases where an admin controls the way members sign in to the connector. Both cases explain an absent **Continue with Claude** dialog box in the beta sign-up from your connector.